Data warehouse and monitoring connectors in Claude Tag are both recommended with read access. A data warehouse connector, for a service such as BigQuery, Snowflake, or Redshift, lets Claude answer data questions with charts in the Slack thread and produce recurring reports. A monitoring connector, for a service such as Sentry, Datadog, or PagerDuty, gives Claude logs, metrics, and errors for debugging and incident work.